**Briefing: the LetMeWatch plugin for Claude**

LetMeWatch is a plugin listed in the Claude marketplace on claude.com, and its subject is video. The listing opens with the line "Give Claude eyes for video" and then explains the method: the plugin extracts key frames using scene detection, and it lets Claude analyze screen recordings, bug reports, tutorials and any video content.

Two terms carry that explanation. Key frames are individual still images pulled out of a video. Scene detection is the technique that LetMeWatch uses to extract them.

The package has two kinds of component, one skill and three slash commands.

*The skill.* It shares the plugin's name, written in lowercase as letmewatch. Its stated job is to analyze video files by extracting key frames with scene detection. The skill's description also tells Claude when to apply it: "Use when the user wants you to watch, review, or analyze a video file (screen recordings, bug reports, tutorials, demos)." Demos are named in that description as a fourth example, alongside the three kinds of video that the plugin's summary lists.

*The slash commands.* These are commands whose names begin with a forward slash, and LetMeWatch includes the following three:

```
/video
/video-dir
/video-last
```

All three names start with `/video`. The second adds the suffix `-dir` and the third adds `-last`.